`kubectl exec` is how the workflow `sched` commands of self-hosted Claude Managed Agents run on Kubernetes. This form lists the open dynamic workflow runs (beta), which are agent-written scripts executing in the background:

```bash
kubectl -n cma-server exec deployment/cma-server -- /usr/local/bin/cma-server sched -config /etc/cma-server/config.yaml runs
```

To end runs, put `end-run <session-id> <run-id>` or `end-run <session-id> --all` where `runs` is. Ended runs can't be resumed. If the server values file sets `earlierNames: true`, use the earlier object names in the command.